An application reading tool output from the beta MCP connector in the Messages API cannot assume that an expected chart is actually an `image` block. The API sometimes omits images from Model Context Protocol (MCP) tools without stopping the response. Claude and the application then see a short notice of the omission, whose phrasing is not fixed. That notice is a `text` block, so the reliable test is the `type` field of every block, checked before any image data is read.